The **Claude Tag Admin** permission lets a person change the **Respond in all channels** switch and the **Enable Claude Tag** switches for Claude Tag, the Claude app that works in Slack channels. Apart from Claude Tag admins, only an Owner of the Claude organization can change them. A healthcare organization should give the permission only to people it trusts to approve a channel as free of protected health information (PHI).